To stop an agent and also give it a new message, use two requests when a Claude Managed Agents (beta) session with async tools sits at `requires_action`. Bundling `user.interrupt` with `user.message` there returns status 400. The same status results from pairing the message with `user.define_outcome`; the fix in that case is about order, since the calls need answers before an outcome is defined.